**Where to pre-approve an action for Claude in Slack**

To let Claude Tag run a specific action without the permission checker stopping it, start at `claude.ai/admin-settings/claude-tag?access=channels`, the **Claude's access > Channels** page. Pick a channel, a workspace, or **Slack** for organization-wide coverage, then switch to the **Advanced** tab. Anyone with the admin access required for that scope's other **Advanced** settings can edit there. Under **Sessions**, the list named **Auto mode allow rules** has an **Add rule** control. Whatever the new rule names will run with nobody approving it at the time.